Most turns in a wedding-planning assistant are small: confirm a date, add a guest. Now and then a couple asks it to rebuild the seating chart around a dozen constraints. The developer runs the whole conversation at a high level of model work so those rare requests succeed, and every small turn pays for it in waiting.

The Claude API offers per-message effort for this mix. Effort sets how many tokens the model spends, and the per-message form changes it between user turns while keeping the cached prefix of the conversation. The assistant can stay at a lower level for guest edits and go higher only for the seating request. Something has to flag the hard turns, either a task type the app already knows or a classifier. Per-message effort has restrictions and rules on when a change takes effect, so check both before shipping.